Push alerts in a fitness equipment maker's employee app will soon tell staff whether their plea for more Claude usage succeeded. The mobile team wants the app to be the only channel for that news.

By default, Anthropic emails a Claude Enterprise member when their spend limit increase request is approved or denied. The Spend Limits API turns that email off for a given decision. In the Python SDK, both `.approve(...)` and `.deny(...)` accept `suppress_notification=True`:

```python
client = anthropic.Anthropic()
increase_requests = client.beta.organization.spend_limits.increase_requests
request_id = "slir_01AbCdEfGhIjKlMnOpQrSt"
policy_allows = True  # the team's own decision

if policy_allows:
    increase_requests.approve(request_id, amount="75000", suppress_notification=True)
else:
    increase_requests.deny(request_id, suppress_notification=True)
```

Any call that omits the flag sends the email, so the team should pass it on both branches. Here `"75000"` means $750.00 for USD. Both methods need an Enterprise Admin API key with `write:spend_limits`, available to Claude Enterprise organizations only.